An inventory tool at a piano-rental company, written in Java, gathers records from several systems into one table. The developer needs to tell which rows are logins that Claude uses, which group each belongs to, and which are flagged as read-only.

Credentials returned by the Claude Tag API (beta, Claude Enterprise organizations only) carry all of that. Their `type` is always `bundle_credential`, and the `id` starts with `apc_`. The `bundle_id` field gives the ID of the Bundle the credential belongs to, and the boolean `read_only` is `true` for a read-only credential. The Java SDK spells some of these differently: `type` is read with `_type()`, the Bundle's ID is `bundleId`, and the flag is `readOnly`. Checking `_type()` and the `apc_` prefix identifies the rows.